While updating an internal software inventory, an administrator reaches the column for how long each vendor keeps data. Her organization configured its own retention period for Claude some time ago, so she is about to paste that value into the row for the Outlook add-in.

That entry would be wrong. Claude for Outlook does not inherit custom data retention settings that an organization may have configured. For this add-in, inputs and outputs are deleted on Anthropic's backend within 30 days of receipt or generation. Exceptions are described in Anthropic's privacy article "How long do you store my organization's data?" at https://privacy.claude.com/en/articles/7996866-how-long-do-you-store-my-organization-s-data. The accurate inventory entry for Claude for Outlook is the 30-day figure, a link to that article for the exceptions, and a note that the organization's custom setting does not carry over.